**To cut latency I was going to fire off all the desktop calls from one Claude response in a thread pool. Any reason not to?**

Yes: those calls must run one after another. When the computer use toolset (`computer_toolset_20260801`) is enabled, a model such as Claude Opus 5.6 can plan a short sequence of actions and return it as several `tool_use` blocks in a single Messages API response. This is called a batch action. A typical one is `left_click`, then `type`, then `screenshot`.

On the wire, a batch action has the same response shape as parallel tool use, which makes a thread pool tempting. The one difference is on your side: the application runs the blocks in order rather than concurrently. Drop the pool for these blocks, execute them in sequence, and return one `tool_result` per block in the next `user` message.